**`except anthropic.APIStatusError as e:` in Python**

`anthropic.APIStatusError` in the Anthropic Python SDK catches non-2xx HTTP responses from the Claude API that earlier, narrower clauses did not take. The caught object offers `e.status_code` and `e.message`. It does not cover a network failure before a response, which needs `anthropic.APIConnectionError`.

```python
try:
    msg = client.messages.create(...)
except anthropic.NotFoundError as e:
    ...
except anthropic.RateLimitError as e:
    ...
except anthropic.APIStatusError as e:
    print(e.status_code, e.message)
except anthropic.APIConnectionError as e:
    ...
```